**Q: How can I tell from Prometheus which Claude Code version each of my self-hosted runners is on, and how full each one is?**

Three runner series cover this. `claude_code_self_hosted_runner_info{runner_id,version,client_label}` always has the value `1`, so the useful data is in its labels. Use it for fleet inventory and for spotting version drift, where some runners run a different version than the rest.

For load, `claude_code_self_hosted_runner_capacity` reports the value configured with the runner's `--capacity` flag, and `claude_code_self_hosted_runner_active_sessions` reports how many sessions are running right now. Each runner, the process that executes Claude Code cloud sessions on your hosts, serves these at `GET /metrics` on its health port. Self-hosted environments are in public beta on Team and Enterprise plans.